Every time the support team at a furniture retailer opens a new Slack channel, Devon works through the same spreadsheet: the ticketing tool, the help-center repository, two websites Claude needs to reach, and a paragraph on how to rank incoming tickets.

That spreadsheet describes a Claude Tag bundle. A bundle is a named set of connectors, repositories, allowed domains, plugins and instructions that Claude uses for one kind of work, such as support triage.

Devon's rows map onto it directly. The ticketing tool becomes a connector, a service Claude Tag reaches with its own credential. The repository goes in as a repository, the websites as allowed domains, and the ranking paragraph as instructions. A plugin, which is a package of skills for a tool or process, can join them. An Owner or a Claude Tag admin creates the bundle.